Before approving a new assistant, an applications manager wants a complete list of the requests it is allowed to send to the plant's business system. For plants on Infor M3, the Claude for Manufacturing plugin provides that list in `shared/erp-connectors.md`. A record-by-record table there takes each thing the plugin reads, such as the part master, production work orders, sales orders, receipts and suppliers, and gives its Oracle NetSuite record, its Infor M3 call and the M3 fields used. Receipts, for instance, map to NetSuite `itemreceipt` and to the M3 call `PPS200MI_LstReceiptsByPO`. The file states the limit directly: "The only M3 calls a skill may make are the ones in this table." A call missing from the table is one a skill may not make.